**Our finance person wants one number for what we'll pay for Claude Team. I sent her the "Projected total" from the Billing page, since that should be the final amount. Did I miss anything?**

You left out taxes. The "Projected total" displayed on your organization's Billing page for a Claude Team plan is not inclusive of taxes, so it shouldn't be passed along as the all-in figure. Any applicable taxes come on top of it. Tax handling varies by region, along with pricing and currency, which means there is no single adjustment that works for every customer. Tell your finance contact that the number you sent is a pre-tax amount.